Planning a maintenance window for a translation agency's job-board product, a developer has to estimate how many Terraform runs two Slack chores need. One channel is going to its team to manage by hand, and another is leaving Claude's setup for good.

With Anthropic's Terraform provider and the Claude Tag API (beta, Claude Enterprise organizations only), the counts differ. The handover needs one `terraform apply`, once `removed` blocks with `destroy = false` have replaced the channel's resource block and any Bundle attachment resources.

Removal from Claude Tag needs two, because the `anthropic_beta_claude_tag_slack_channel` resource has deletion protection. The first apply sets `deletion_protection = false` and `enabled = false`; with a restricted compliance configuration, `enabled` isn't changed. The second runs after the resource block is deleted, and it irreversibly deletes the channel's settings, sessions, memory, and other Claude Tag data.